**Q: I added a connector for our Claude for Government organization and switched a tool on under Tool policy. Users say it still asks every time and they can't change that. Bug?**

That is how it's designed to work. For each connector an administrator adds, **Tool policy** lets the administrator switch individual tools on or off. A tool that is on needs approval each time Claude uses it, and no lasting approval is offered. A tool that is off is blocked. In both cases the users' own controls are locked.

So "on" means available with a prompt on every use, not pre-approved. One exception applies: a tool with the **Widget tool** badge is treated as not listed while it is on, so the user's own choices decide whether Claude asks first.